**Environment, agent definition and `resources` in a migration**

An environment, an agent definition and `resources` (C#, Go: `Resources`) are what you set up when migrating to Claude Managed Agents (beta). The environment supplies the networking and runtimes the agent needs. The agent definition receives your ported system prompt and tool selection. Local files that the agent reads are uploaded through the Files API and mounted as `resources`. Creating an environment in Python:

```python
environment = client.beta.environments.create(
    name="weather-env",
    config={
        "type": "cloud",
        "networking": {"type": "limited", "allow_package_managers": True},
    },
)
```